**Herogen roadmap at Delivery Hero: what features were planned next?**

Three items were on Delivery Hero's roadmap for Herogen, the company's autonomous software delivery agent built on Claude Opus 4.5 as its primary coding model. First, Herogen was to coordinate changes across multiple connected services. Second, it was to get a Slack integration for human handoffs, the points where the agent passes work to a person. Third, engineers were to be able to call Herogen into pull requests that already exist. The Claude customer story on Delivery Hero presented these as plans. At the time of the story, Herogen took tasks assigned through Jira and submitted its results as pull requests for review.